**Q: If a draft from the legal-clinic plugin looks clean, can I send it to the client as is?**

No. The `/ramp` onboarding skill in the legal-clinic plugin, part of Anthropic's claude-for-legal repository, teaches law clinic students that every output is a starting point. Its wording is blunt: "If it went to a client or a court without you reading it critically, something went wrong." The habit applies to everything the plugin produces, including a first draft from `/draft` or routine correspondence from `/client-letter`. You read the output critically first, and the work then goes through the review process that your supervising professor set for the clinic.